**Making one path off-limits for sandboxed writes in Claude Code**

Sandboxed commands can write to the working directory by default, yet a particular path within it, or anywhere else, may need to stay unchanged. Listing that path in `sandbox.filesystem.denyWrite` stops sandboxed writes to it, and a writable parent directory doesn't undo the block. The key has no value until you set one. User, project, local, and managed settings files may each supply an array of path strings in the sandbox prefix syntax, and the entries from all scopes loaded by the session are combined.